**Design review tomorrow. What strategies can I list for dealing with invalidated thinking blocks on the Claude API?**

List three. They address failures of the prefix check, which models with preserved thinking (such as Claude Sonnet 5.5) run on the content before each thinking block.

1. **Append-only:** return assistant turns exactly as received, keep `system` and `tools` fixed, and add updates as new messages at the end. Your code then causes no failures.
2. **`prefix_mismatch_behavior: "error"` on every request:** each failure becomes a 400 error that you catch. It needs the beta header `thinking-binding-controls-2026-08-01`.
3. **Setting unset:** handle both behaviors, by catching the 400 error and also watching for failing thinking that reached Claude.

Only the first two give one result on every request.